**I never set `allowed_callers` or enabled code execution, yet my `web_search_20260209` request runs code. Where does that come from?**

From the tool's defaults. In the Claude API, dynamic filtering (Claude writing code that filters search results before they reach the context window) runs the search from inside code execution. The `allowed_callers` field controls how web search gets called, and on `web_search_20260209` and later it defaults to `["code_execution_20260120"]`. When filtering runs, the API provisions the code execution that the request needs by itself, so `tools` doesn't need a code execution entry. These code execution calls add no charges beyond standard token costs. Dynamic filtering is available with Claude 4.6 and later models and Claude Mythos Preview.